**Kernel sharing and sandbox isolation on EKS, AKS and generic clusters**

How well a self-hosted Claude Managed Agents sandbox is isolated on Kubernetes depends on its container runtime. Under `runc`, sandboxes use the same kernel as their node and are less isolated; that option exists for EKS, AKS or generic clusters whose nodes can't run gVisor or Kata. On a cluster declared with `platform: generic`, the stated requirement is a sandboxed runtime, gVisor or a different one, exposed through a RuntimeClass. The operator tells the chart which RuntimeClass to use by writing its name into `runtimeClass.name` in `cma-values.yaml`.